**I resume after `pause_turn` by resending the response, but Claude then can't find the CSV it wrote a moment earlier. What am I missing?**

Most likely the container ID. With the code execution tool, a `pause_turn` stop reason means the API paused a long-running turn, and passing the response back as-is in a subsequent request lets Claude continue. That part of your flow is correct.

The follow-up request also has to name the container the turn was using. The paused response includes a top-level `container` object with an `id`. Send that ID in the top-level `container` request parameter, which in the Python SDK looks like `container=response.container.id`. If you omit it, the request runs in a new container, and files from earlier in the turn, including your CSV, are lost.